**Scheduling an Enterprise Frontier Safeguards rollout**

Enterprise Frontier Safeguards (EFS), currently in beta, is Zero Data Retention for eligible organizations that use Claude's most capable models. Several settings connected with EFS and its related data controls take effect after a delay, so time your checks and your move to production accordingly.

1. **Switch on customer-owned storage.** This places Sealed Safety Data (encrypted prompts, responses and model reasoning) in a bucket in your own cloud account. For a new workspace, or one with no bucket yet, the change usually lands within 10 minutes, though it can run longer. Watch for the first new object in the bucket, then allow another 10 minutes.
2. **Allow for the key.** A customer-managed key (CMEK) lives in your own key management service and encrypts your data. If the workspace already serves traffic, the key can need up to a day to take effect. A workspace without your own key is encrypted with an Anthropic-managed key.
3. **Check Access Transparency.** This is the record, offered through the Compliance API, of Anthropic personnel accessing your data, within the scope that the feature covers. Recording begins within 2 hours of turning it on. Each event reaches your Activity Feed within 2 business days of the access it describes. On Claude Platform, data in customer-owned storage has no Access Transparency record.
4. **Handle workspaces that stay on Anthropic-managed storage.** These aren't on EFS. On Claude Platform (the Claude API, set up in the Claude Console), such a workspace may show **Who reviews flagged cases?**. Picking **Anthropic** enables Anthropic Human Review, and picking **My organization** disables it. Either change needs up to 2 hours to apply.